To have Claude Desktop check `claude_desktop_config.json` MCP servers in Chat and Cowork against your managed allow and deny lists, you need more than the default, which covers only local Code tab sessions. The broader mode keeps the Code tab checks, adds Chat and Cowork (desktop extensions are excluded), and adds SSH sessions on Claude Desktop v7.37095.0 or later. You select it with the value `"all"` of the managed key `desktopMcpServersListScope`, available from v6.28899.2:

```json
{ "allowedMcpServers": [{ "serverName": "tickets" }], "desktopMcpServersListScope": "all" }
```